# Frequently asked questions: moving `ant` to a second machine

These questions tend to arise when scripts that use `ant`, the command-line interface to the Claude API, start running on another host.

**Can I use `--debug` to see which API key the new machine is sending?**
The trace will not reveal it. `--debug` prints the HTTP request and response, but it redacts API keys, so the line shows only `Authorization: Bearer <REDACTED>`.

**Where do I read about credentials for that host?**
The CLI authentication options documentation handles API keys, headless hosts, multiple workspaces and named profiles. A named profile is selected for one command with the global `--profile` flag.

**Do I need to configure a beta header there for agent commands?**
No. Agents are in beta, and commands in the `beta:` namespace attach the right header on their own. To confirm it on the new machine, run:

```bash
ant --debug beta:agents list
```

In the example trace for this command, the header reads `Anthropic-Beta: managed-agents-2026-04-01`.

**How do I see which resources `ant` offers without leaving the shell?**
Run `ant --help` for a local list. Each API resource that the CLI exposes also has its documentation in the Claude API reference.

**We now want our resources kept in a repository. What covers that?**
The CLI scripting and automation documentation does. Its topics are version control for API resources, scripting patterns, and use of the CLI from Claude Code.

**Does an exported `ANTHROPIC_CUSTOM_HEADERS` affect only `ant`?**
No. This environment variable adds your own HTTP headers to requests, and it requires the latest version of `ant`. Once it is exported, other programs in the same terminal that read it send those headers too, including Claude Code and programs that use the SDK.